**Day-to-day control and co-employment risk with staffing agencies**

Putting a worker on a staffing agency's payroll does not by itself remove risk for the client company: if the company controls the work day to day, co-employment risk exists, and the applicable joint-employer standard should be researched when it is relevant. A company-to-company Vendor/SOW engagement, in which the worker's employer is the vendor entity, is rated the cleanest structure, on the condition that the facts support it. Both assessments are those of the worker-classification skill that Anthropic publishes in its claude-for-legal repository for analyzing proposed engagements.